**New to Claude Code here. I typed `/code-review ultra` with nothing after it. What did it compare my work against?**

With no base branch given, Claude Code compares your branch against the repository's default branch. If the two have no commit in common (no merge-base) and the review is refused, the error names that default branch and recommends stating your base yourself:

```text
Could not find merge-base with main. Pass the base branch explicitly (e.g. `/code-review ultra develop`) or make sure you're in a git repo with a main branch.
```

So if your work actually branched from `develop`, add that name after the command:

```text
/code-review ultra develop
```